**Q: I've been using Cowork the way I use Claude Chat: ask something, read the reply, follow up. It works fine, but I don't see the big deal. Am I doing it wrong?**

That pattern is most people's first instinct when they arrive from Chat, and it does work in Claude Cowork. It just isn't where the payoff is. You get the most from Cowork when you give it work you would normally do yourself, not work you would normally ask about. Making that switch is the single biggest shift for new Cowork users. Try picking something you would otherwise assemble by hand, describe the outcome you want, and let Claude plan and complete it.